A parking-payments company created its Claude Platform resources by hand during a pilot. Now a policy says all infrastructure must be declared in Terraform, and the engineer in charge fears this means deleting everything and rebuilding it.

Terraform can be used with Claude Platform resources, and that includes importing resources that already exist. The pilot's resources can be brought under Terraform through import.

Credentials need attention first. The ones required vary with the kind of resource, so a credential that works for one kind can't be assumed to work for all of them. The engineer should list the kinds of resource the pilot created and check the credentials each needs. Claude Platform's Terraform guide covers installation, authentication, per-resource credentials, how each resource behaves under Terraform and importing, either directly or through links to the pages on those topics.